Continuity matters in a comic-book writing assistant, so its developer adds one line of guidance for summaries: "Track costumes and who knows whose secret identity." She assumes the line is appended to whatever the server normally says. One attempt then comes back with no summary and `stop_reason: "tool_use"`.

In on-demand compaction on the Claude API (beta `compact-2026-09-04`, `"compaction": {"type": "summarize"}`), custom `instructions` replace the server's summarization prompt whole. Nothing of the default remains, and the request still carries the conversation's `tools`. Her text therefore has to ask for text only and no tool call:

```text
Summarize this conversation. Track costumes and who knows whose
secret identity. Reply with text only and do not call any tool.
```

A blank value behaves differently: it counts as absent, so the server's own prompt is used.